**Three reports compared: sitrep, postmortem and handoff in claude-tag-oncall**

Three skills in the claude-tag-oncall plugin, which gives Claude Tag (@Claude in Slack) its oncall abilities, produce written reports.

| | `incident-sitrep` | `incident-postmortem` | `oncall-handoff` |
|---|---|---|---|
| Timing | While the incident is live | Once the incident is over | At rotation change |
| Channel | Incident channel | Incident channel | Monitoring channel; also works from an incident channel |
| Audience | Late arrivals, people outside the team | People who weren't there | Outgoing and incoming oncall |

A sitrep, short for situation report, contains a two-sentence TL;DR, impact, changes since the last one, work in progress and who has it, what's needed, the next update time, and one chart. It appears in the thread when someone asks, or top-level on a sparse schedule, hourly or slower, until resolution. Its facts come only from people in the channel and Claude's own reads. Customer, exec and support versions go to a person to review and send.

The postmortem fits on one screen and covers what happened, impact, timeline, why, fix, follow-ups, and one chart. It is the incident's final pinned post and is edited in place, unless write-ups live in the team's doc tool or the person's own copy. In that case only a link is posted and nothing is pinned. A person edits and publishes it.

The handoff normally runs as a scheduled routine so that the report is waiting when the shift turns over, though a manual ask works too. The skill builds the summary and posts it directly as the report. The outgoing oncall corrects it in place, and the incoming oncall is walked through open items, with their takeover noted.

Across the whole plugin, trends appear as charts rather than prose.